# Decision guide: change the host or fix the host?

Some Claude Desktop SSH remote session errors mean that the user picked an unsuitable host. Others mean that a suitable host needs work. The first three rows apply to devices with `sshHostProgramsPreinstalled` on, where administrators preinstall Claude Code and the SSH helper (the remote server).

| What the user sees | Decision |
|---|---|
| `Your organization allows SSH sessions only on Linux hosts it has set up for Claude.` | Change hosts: connect to a Linux host with the programs preinstalled. If this host is already Linux, fix the account by switching the SSH user's login shell from PowerShell to another shell. |
| `Ask your admin to set up Claude on <host>` | Fix the host. Claude Code or the SSH helper is missing, or the host `doesn’t have the version of Claude this app needs`. Install the missing versions, and verify that the SSH user can enter each parent folder. |
| `Ask your admin to check Claude’s installation on <host>` | Fix the installation, using the causes below. |
| "A required sandbox isn't available", Linux, `dependencies are missing` | Fix the host. Check it first, install the sandbox dependencies, then have the user send a message in the session. |
| "A required sandbox isn't available", Windows | Change hosts: use macOS or Linux, because Claude Code reports no sandbox on Windows. |

Both sandbox rows describe Claude Code exiting at startup because it requires a sandbox that the host doesn't offer.

For the installation card, suspects include a build made for a different processor or C library, a file that the SSH user can't execute, and a host application allowlist that hasn't trusted the file yet. A file or parent folder may also fail the conditions for installed files, or Claude Code may report a version that doesn't match its file's name.